# What five async tool fixes change, and what they can disturb

These 400 errors come from Claude Messages API requests with async tools: the wait tool, running results (`status: "running"`), or late results that follow an earlier result of a call. "Converting" a call means ending it, replacing its first result with one final result, and removing its late results. Conversion invalidates the prompt cache from the first edited message and can fail the prefix check on thinking blocks.

**Convert everything and remove the wait tool.** `not available for HIPAA-configured organizations` requires this, since organizations with HIPAA readiness enabled have no access to async tools. `does not support async tools` accepts the same fix, though moving to a model with async support is an alternative. Removing the wait tool invalidates the cache from the start.

**Convert the async calls.** A conversation with running or late results plus a `compaction` block from compaction on demand can use neither the `compaction` parameter nor compaction at a token threshold. Conversion restores the parameter.

**Convert one call.** A late result that ends a call can't carry `tool_reference` blocks. Deleting them works, with brief text about the outcome added if `content` is left empty, but Claude loses the blocks. If Claude might need them, from that result or from a progress update, convert only that call and put just the blocks in its final result. Other calls and the wait tool are untouched.

**Edit the advisor tool.** For `cannot be used as an advisor in a request that uses async tools`, choose a supported advisor `model` or remove the tool. With thinking blocks in `messages`, either edit can fail the prefix check, and removal has extra conditions.

**Rename.** `Tool names must be unique` means two tools share a name, such as a custom `wait` beside the wait tool. Rename the custom tool and its past calls in `messages`.